Before a hackathon demo, a student building a chess-commentary bot in Go wants to look at what gets recorded for each Claude request. There is no monitoring server to send anything to, only a terminal window.

OpenTelemetry tracing with the Anthropic Go SDK can print each span, the record of one operation, to the console. The piece that decides where spans go is the exporter, and the console one lives in `go.opentelemetry.io/otel/exporters/stdout/stdouttrace`:

```go
exporter, err := stdouttrace.New(stdouttrace.WithPrettyPrint())
if err != nil {
    panic(err)
}
```

`stdouttrace.New` returns two values, the exporter and an error, and the error gets checked before going on. The exporter then feeds a tracer provider, built with `sdktrace.NewTracerProvider(sdktrace.WithSyncer(exporter))`. That provider is registered with `otel.SetTracerProvider(provider)` before the bot's first Claude call that should be traced.